**Mounting a GitHub repo for Claude Managed Agents in TypeScript: where do the token, the path and the branch go?**

All of them sit on one `github_repository` resource, which is attached to the session through the `resources` array of `client.beta.sessions.create`. Given an existing `agent` and `environment`:

```typescript
const session = await client.beta.sessions.create({
  agent: { type: "agent", id: agent.id, version: agent.version },
  environment_id: environment.id,
  resources: [
    {
      type: "github_repository",
      url: "https://github.com/owner/repo",
      mount_path: "/workspace/repo",
      authorization_token: process.env.GITHUB_TOKEN,
      checkout: { type: "branch", name: "main" },
    },
  ],
});
```

`url` identifies the repository and `mount_path` sets its location, here `/workspace/repo`. The token goes in `authorization_token`, read in this case from the `GITHUB_TOKEN` environment variable. The branch is chosen by `checkout`, an object with `type: "branch"` and a `name`.